**Q: If the Claude Console lets me save a workspace with our old EFS bucket selected, that means Anthropic can write to it, doesn't it?**

Not always. With Enterprise Frontier Safeguards (EFS, in beta), there are two cases where Anthropic doesn't check a **Draining** bucket, one that a workspace used before but none uses now, ahead of the save: on Claude Platform on AWS, and when your IAM roles have fixed names. In either case the save can succeed even though Anthropic can't write to your Amazon S3 bucket. So once a bucket's IAM roles are gone, don't select it for a workspace until they're back. If CloudFormation created them, redeploying the template won't restore access, so contact your Anthropic account team first.